**I keep seeing the name Claude Cowork. What is it, and what is it supposed to do for me?**

Claude Cowork is Anthropic's knowledge work agent, which the company called new in an article dated June 5, 2026. Its purpose is delegation. You hand Claude the work of producing something useful, such as a deck, a doc, a spreadsheet or an email, instead of assembling it yourself. Anthropic's stated reason for building it this way is that handing off that work lets you focus on the more strategic and creative problems that occupy your time. In short, Claude takes on the production work through Claude Cowork, and your attention goes to strategy and creative problem solving.